Reviewing a junior colleague's pull request, Kenji notices that the server packs a copy of the tool's arguments into a string on the very first follow-up question, in case it forgets what the user wanted.

That copy is unnecessary under Model Context Protocol SEP-2322 (Multi Round-Trip Requests, Final, created 2026-02-03). The string is `requestState`, an optional value that the client echoes back to the server. In the SEP's Azure DevOps example, the first `input_required` response omits it: the client re-sends the original arguments on retry, and nothing else has been gathered yet. The retry's `params` then carry `inputResponses` (the user's answers) and no `requestState`:

```json
"params": {
  "name": "update_work_item",
  "arguments": {
    "workItemId": 4522,
    "fields": { "System.State": "Resolved" }
  },
  "inputResponses": {
    "resolution": { "action": "accept", "content": { "resolution": "Duplicate" } }
  }
}
```

The example first uses `requestState` in round two, when an earlier answer must be kept. For binding requirements, Kenji consults the current MCP specification, since the SEP is a historical record.